### If I can download a generated file, can I delete it too?

**Q:** In most REST APIs I've used, anything I can fetch by ID I can also remove by ID. I fetch `claude_gen_file_...` files through the Compliance API without trouble. Which endpoint deletes one?

**A:** None does. Claude's Compliance API has no way to delete a file with a `claude_gen_file_...` ID on its own. The generated-file endpoints, `/v1/compliance/apps/chats/generated-files/*`, are where you get that file's content or metadata. Trying the file endpoints, `/v1/compliance/apps/chats/files/*`, fails too: they reject this ID form with a 400 `invalid_request_error` starting `Invalid claude_file_id format:`. Check the prefix first, because a chat message's `generated_files` array can also hold `claude_file_...` IDs, and those follow separate deletion steps.